**Looking up a service account's membership in a workspace**

An organization administrator who wants to read how a particular service account belongs to a particular workspace can fetch that single record through the Claude API. Send a GET request to the path below, filling in the two IDs:

```
/v1/organizations/workspaces/{workspace_id}/service_accounts/{service_account_id}
```

You need an `org:admin`-scoped OAuth access token for this request, and an Admin API key will not work. The operation is part of the beta organization API and is named Get Service Account Workspace Member.